**How Claude Code 2.1.326 guards its sign-in files**

Writing to Claude Code's own sign-in files through Claude's file tools has been refused since release 2.1.326. Shell commands are handled differently: the Bash permission check asks first, and it does so for more of the commands that reach those files than it did before. The example of a sign-in file that Anthropic's changelog names is `.credentials.json`.